**Forum answer: "My scanned slide decks fit the token limit, so why can't I send them all to Claude?"**

> I have 450 scanned slides from old conference talks, one image each. My token math says they fit. What else could stop a single Claude API request?

Tokens are only one of three ceilings here.

**The context window.** This is the token limit for a request's input plus Claude's output. It holds up to 1M tokens depending on the model. Most Claude models have 1M, and some have 200k.

**The image and page count.** One request can include up to 600 images or PDF pages, but only 100 on a model with a 200k-token context window. Your 450 slides are under 600, yet on a 200k model they need at least five requests.

**The request size limits.** A request with many images or large documents might reach these before it reaches the token limit. Passing the first two checks therefore does not guarantee that the request goes through, and splitting the decks into batches may still be necessary.

I would also replace the hand calculation with real numbers. The token counting API gives an estimate before you send anything. After a trial batch, read the `usage` field, which every response includes and which reports what the request actually consumed.

Those counts matter for price too. Long-context requests are billed at standard pricing on Claude models other than Claude Haiku 5.5, where a prompt over 100,000 tokens costs more. If you choose Claude Haiku 5.5, compare each batch's estimate against 100,000 before sending it.